Who rules on whether a bug is proven or a fix is accepted? Code does, never an agent, in the Claude Cookbooks recipe that sets a team of agents on a pull request. The agents supply the material: a bug finder, a fresh agent writing a failing test per bug, and a patcher for the proven bugs. That recipe is "Unblocking code review with the Claude Agent SDK".